**Q: Is there a built-in way to put our own approval step in front of Claude, where our server says yes or no first?**

Claude Enterprise organizations have one, called Inference hooks; other organizations can't use it. You choose an AI security server, an HTTPS endpoint that returns verdicts, and Claude holds each checked item until that server replies with allow or deny. Processing comes after the verdict.

Prompts and tool calls are what gets checked by default. A beta option extends the checks to uploaded files and to their Microsoft Purview sensitivity labels, also known as MIP labels. Setup happens in claude.ai and takes the `organization:manage` permission, which only the Owner and Primary owner roles hold.